Asked whether a household's holdings may be saved for stress testing, a tidy-minded planner replies, "Fine, as long as you remove it when we're done." The portfolio-rebalance-review skill in Anthropic's Claude for Financial Advisors plugin sorts conditional answers by whether Claude can meet the condition. A yes tied to something achievable, such as using a proxy security the advisor names or excluding a position, is agreement to the save with that condition attached. Deleting the saved portfolio afterwards is not achievable, because the plugin has no tool that removes one from the analytics platform's library. The skill therefore does not treat the planner's reply as agreement. It directs Claude to say in one line that it can't delete the portfolio, then continue as though no agreement was given: nothing is saved and the analytics don't run.